**Annotated shell session: gathering Claude Platform admin docs before writing a tool**

An engineer is about to build an internal admin tool for a Claude Platform organization. Docs URLs that end in `.md` return Markdown, so `curl` is enough to read each page in a terminal.

```bash
curl https://platform.claude.com/docs/en/manage-claude/admin-api.md
curl https://platform.claude.com/docs/en/api/admin.md
curl https://platform.claude.com/docs/en/manage-claude/rate-limits-api.md
curl https://platform.claude.com/docs/en/manage-claude/wif-admin-api.md
curl https://platform.claude.com/docs/en/manage-claude/usage-cost-api.md
```

**First command.** This fetches the guide to the Admin API, the API for organization management. It answers the tool's earliest questions: how to authenticate, and how to call the API from an SDK or the CLI.

**Second command.** The Admin API reference supplies endpoint parameters, responses and pagination, which the engineer needs when writing the calls themselves.

**Third command.** One screen of the tool shows rate limits. The Rate Limits API provides that report at the organization level or for a workspace, and this page explains the report endpoints and the filters they accept.

**Fourth command.** Another screen lists service accounts. These belong to the WIF Admin API, together with federation issuers and federation rules.

**Fifth command.** An older job that the tool replaces called the legacy `usage_report` and `cost_report` endpoints. This page documents the pair and lists the platforms that offer them. They are curl-only and not in the SDKs, so that part of the tool cannot use an SDK method.